# Steering a long agent run on Claude Fable 5.2

Consider an agent that spends hours refactoring a repository through the Messages API. Its harness has four things to manage: growing history, a changing tool set, tool selection, and thinking depth. Claude Fable 5.2 has a specific answer for each.

History is constrained by the prefix check, a test of whether `system`, `tools`, or earlier messages differ from what preceded a thinking block when it was produced. A failure is a 400 error, so a harness shouldn't rewrite old messages itself. Compaction on demand, a beta enabled by the `compact-2026-09-04` header, lets the harness decide when older turns give way to a summary.

Tools often change between phases, for example when a deployment tool becomes relevant after tests pass. Editing `tools` would alter the prefix. Mid-conversation tool changes (beta) carry additions and removals in a `role: "system"` message. The header is `inline-tools-2026-09-15` on the Claude API, Claude Platform on AWS, Claude Models on Google Cloud (Anthropic managed), and Microsoft Foundry. For changes that name a tool by reference, `mid-conversation-tool-changes-2026-07-01` works on the platforms that support it. Both this feature and compaction help the history stay append-only.

Tool selection can't be compelled. Claude Fable 5.2 responds to `tool_choice: {"type": "any"}` and to `tool_choice: {"type": "tool", "name": "..."}` with a 400 `invalid_request_error`, whereas `{"type": "auto"}` is accepted.

Thinking depth follows effort, whose levels run `low`, `medium`, `high`, `xhigh`, `max`. Begin with `high`, the API default, where most of the capability gain is already available. A refactor that ranks among your hardest long-running coding work is a candidate for `xhigh`, provided you've measured a gain. Keep `max` for testing the model's ceiling or for the uncommon task where time and tokens are no concern.